**Q: My understanding is that clean-data-xls has to ask me before it deletes duplicate rows. True?**

True. The clean-data-xls skill in Anthropic's anthropics/financial-services repository tells Claude to confirm with the user before carrying out destructive operations, and removing duplicates is one of the three examples it names. The other two are filling blanks, meaning empty cells in otherwise-populated columns, and overwriting original values. This rule belongs to the Apply step, the last of the skill's four steps, and the confirmation is meant to come before the operation is performed. By that point Claude has also been told to show a summary table of proposed fixes.